A creative practitioner has two jobs that the 4D Framework's loops can support: putting their own practice into words, and deciding what role AI should have in it. The first job goes to the inner loop, which pairs Description with Discernment. The second goes to the outer loop, which pairs Delegation with Diligence. This distinct use of the Two Nested Loops belongs to AI Fluency for Creative Work on Claude Academy.